**Interface spec: a small helper layer over Claude Managed Agents memory writes**

This spec defines four helpers for a service that maintains an agent's product-catalog notes. The notes are memories, meaning text documents inside a memory store. The endpoints are in beta and use `anthropic-beta: agent-memory-2026-07-22`.

**Add a note.** The helper calls `memories.create` with a `path`. It exposes no hash argument, since CreateMemory does not accept a `precondition`. If the path is taken, the API answers `409` with `memory_path_conflict_error`. The helper does not retry. It returns the `conflicting_memory_id` from the error, so the caller can edit that memory by ID through UpdateMemory.

**Edit a note.** The helper calls UpdateMemory, the one operation that takes a `precondition` object. The caller supplies the SHA-256 hash of the content that it expects to replace:

```http
POST /v1/memory_stores/{memory_store_id}/memories/{memory_id}

{
  "content": "Model B kettle: now ships in blue.",
  "precondition": {"type": "content_sha256", "content_sha256": "..."}
}
```

When the stored content has a different hash, the request fails with `409` and `memory_precondition_failed_error`. The API treats the precondition as optional, but this helper always sends it.

**Move a note.** This is UpdateMemory again, addressed by the `mem_...` ID and carrying a new `path`. A caller may include new `content` to relocate and rewrite in one request.

**Remove a note.** DeleteMemory has its own optional hash parameter, `expected_content_sha256`. The helper passes the hash under that name and never wraps it in a `precondition`.

**Error mapping.** The two named errors share status `409`, so the helpers branch on the error name.